**Q: Surely there's an `agent_not_found_error` among the pause reasons in `anthropic_beta_deployments`? I can't find it.**

The schema has no such attribute. In this data source of the Anthropic Terraform provider, the error types for a paused deployment's failed run are listed under `items.paused_reason.error.error`, and five of them end in `_not_found_error`:

- `environment_not_found_error`
- `file_not_found_error`
- `session_resource_not_found_error`
- `skill_not_found_error`
- `vault_not_found_error`

The one attribute named for the agent is `agent_archived_error`. Environments and vaults are the two things that appear with both endings, since the list also includes `environment_archived_error` and `vault_archived_error`.